After a term of using Claude to draft practice exercises, a secondary-school French teacher has opinions. She has noticed several kinds of mistakes and has an idea or two for improvements. None of this attaches to one single reply, and so far she has only told colleagues in the staff room.

Anthropic accepts this kind of input by email. Users can write to feedback@anthropic.com with their thoughts or suggestions about Claude. The teacher can set out her observations and ideas in a message of her own and send it to that address. There is also a second route for narrower cases: when one particular response from Claude is unhelpful, the thumbs down button lets Anthropic know about that response. Her term's worth of general remarks fits the email address, while the next faulty exercise fits the button.